Nobody on a podcast-hosting team can say who changed their recurring show-notes job or why. The team lead wants such changes to pass through pull requests, as application code does.

The job is a scheduled deployment in Claude Managed Agents, and it can be managed as code. The `ant apply` command (`ant` CLI 1.30.0 or later) syncs API resources with repository files, and deployments are on its list along with agents, environments, skills, memory stores and vaults.

The team describes the deployment in a file, applies from the repository root, and approves the plan. In CI, reviewers see `ant apply --dry-run .` on pull requests, and the default branch runs this after merge:

```bash
ant apply --yes .
```

The lockfile, `claude-lock.json`, records resource IDs and has to be committed afterward. If it never reaches the default branch, the next run creates new resources again, scheduled deployments included.